**Our editorial team maintains the style rules, while each writer's preferences change constantly. Should both live in one Managed Agents memory store?**

Two stores fit better. In Claude Managed Agents (memory stores are in public beta), a session can attach up to 8 stores, and attaching several is the approach when slices of memory have different owners or lifecycles. Each entry has its own `access`, so the shared reference can be read-only while the per-user store is writable. In Python:

```python
session = client.beta.sessions.create(
    agent=agent.id,
    environment_id=environment.id,
    resources=[
        {"type": "memory_store", "memory_store_id": style_store.id, "access": "read_only"},
        {"type": "memory_store", "memory_store_id": writer_store.id, "access": "read_write"},
    ],
)
```

Each store gets its own directory at `/mnt/memory/<store-name>/`. On self-hosted sandboxes, `bash` can still alter the local copy of a read-only store.